**README for a Claude plugin**

A README isn't needed for a Claude plugin to load, but it is required for publishing the plugin in Anthropic's directory. The directory displays the README as the listing's description, and validation blocks any submission that lacks one. Write at least 40 words, with words inside code blocks excluded from the count. The text should say what the plugin does, how to use it, and what data it sends.